**Lifecycle of a spawn-script sandbox**

A spawn-script sandbox in self-hosted Claude Managed Agents (beta) is the sandbox that your script launches for one claimed work item. Its image uses `ant beta:worker run` from the `ant` CLI as the entrypoint. The lifecycle has three stages: it starts and reads the session details from environment variables, it handles that one session, and it exits. Claiming work is the job of the poller on the host.